**Q: I pay for Claude Pro with my personal card, but I'd like my freelance business name to appear on the invoices. Possible?**

Yes. For Claude Pro, Max, and Ultra subscriptions purchased on the web, invoices can carry a name other than the one tied to your payment method. Go to Settings > Billing and, while adding or updating your payment method, check the box labeled "Use a different name on invoices". For an existing subscription, click "Update" next to the payment method to reach the payment update form. Invoices that are already paid cannot be edited or reissued, so they keep the name they were issued with.